For a request that pairs a JSON schema with a server tool such as web search on Claude Opus 5.6 or Claude Sonnet 5.6, the method to call in the Python and TypeScript SDKs is `messages.create()`, with the schema set in `output_config.format`. The reason lies in which block gets read: structured JSON sits in the last `text` block, while the validating helper takes the first. That helper also throws on truncated JSON and gives a null `parsed_output` when `content` holds nothing. Its name is `messages.parse()`.